**A capital letter can turn off the Claude tab**

Writing `Standard` instead of `standard` in an MDM profile or bootstrap response turns off the **Claude** tab in Claude Desktop on third-party platforms (3P), because the app treats any value it doesn't recognize as `off`. Lowercase `standard` enables Unified Claude, the shared tab for chats and tasks, including on earlier versions. Leaving the value unset has the same effect as `standard` on current versions, which apply that default at startup. The key that holds these values is `desktopHome`.